An arcade chain's kiosk helper uses one Haiku model and one Sonnet model, and franchisees deploy it on different clouds. Staff need to push a rule such as "lane 4 is closed" into chats that are already open.

Mid-conversation system messages handle this: the app appends a `role: "system"` message to `messages` in the Messages API. Claude Haiku 5.5 is the only Haiku model listed for the feature, and Claude Sonnet 5.6 and Claude Sonnet 5.5 are the only Sonnet models, on each of these platforms:

- Amazon Bedrock (bedrock-runtime), through InvokeModel only
- Claude Platform on AWS
- Claude Models on Google Cloud (Google managed)
- Microsoft Foundry, hosted on Anthropic or on Azure

Claude Sonnet 5.6 has a caveat. When a question asks for only a calculation's result, a system message right after it can lead to a wrong answer, so that text belongs before the question in the same user message.